Which release of the Python client first sends requests under Claude API version `2026-10-21`? Because the Anthropic Python SDK links the API version to its own major version, the answer is a major release: 2.0.0. A project still on an earlier major version of the `anthropic` package moves to `2026-10-21` by upgrading. To confirm the release in use at runtime, print the version:

```python
import anthropic

print(anthropic.__version__)
```